The planning ticket at an online language school read "upgrade all models to 5.6." The school uses earlier Claude versions for essay feedback and for quick vocabulary hints, and the developer assumed the whole lineup advanced under one number. She then went looking for upgrade instructions for a Haiku model at 5.6 and could not find any.

The latest Claude models covered by Anthropic's migration guides on Claude Platform carry three different version numbers. Claude Fable and Claude Mythos are at 5.2. Claude Opus and Claude Sonnet are at 5.6. Claude Haiku is at 5.5.

Her fix is to rewrite the ticket with a full model name for each feature. Essay feedback might target Claude Opus 5.6 or Claude Sonnet 5.6, while vocabulary hints might target Claude Haiku 5.5. Each migration guide carries model names and versions in its title, so those full names lead her to the right one.